The code execution tool definition on the Claude API has two fixed fields and takes no further parameters:

```json
{
  "type": "code_execution_20250825",
  "name": "code_execution"
}
```

`type` picks the tool version; the current ones are `code_execution_20250825`, `code_execution_20260120`, and `code_execution_20260521`, and every supported model accepts all three. On Claude Haiku 4.5, the two newer versions behave like `code_execution_20250825`. Whichever version you choose, `name` has to be `code_execution`.